Tags on chats and sessions is a Claude Enterprise feature that Anthropic announced in beta on December 11, 2026. It lets a user attach a cost code to a chat, a Claude Code session, or a Cowork task. Anthropic's example of such a code is CC-1042. Once work carries a tag, admins can see the spend for that work by tag.